`each tool_use must have a single result` is a 400 error from the Claude Messages API. With async tools, where a call can receive more than one result, it means that two results for one call have no response from Claude between them in `messages`. Two progress updates in a row can cause it. So can a response that was left out of `messages` because it was empty or because `max_tokens` cut it off.